A developer calling the Claude API may receive an ordinary-looking response that is empty, or one whose answer stops midway. One cause is that a check running on the request or on the response declined the work and ended the response, either before any output or after some of it was written. These checks are called safety classifiers, and the response they produce when they decline is called a refusal.